**Which import goes with which tracing task in a C# Claude API project**

Each OpenTelemetry task around the Anthropic C# SDK brings in its own types. Choosing a content mode relies on `OpenTelemetryContentMode`, found in `Anthropic.Core`. Starting or reading your own spans relies on `ActivitySource` and `Activity`, which live in `System.Diagnostics`. Injecting trace context into request headers needs `TraceContextPropagator` and `PropagationContext` from `OpenTelemetry.Context.Propagation`. Alongside these, the file imports `Anthropic`, `OpenTelemetry` and `OpenTelemetry.Trace`.

```csharp
using Anthropic;
using Anthropic.Core;                      // OpenTelemetryContentMode
using System.Diagnostics;                  // ActivitySource, Activity
using OpenTelemetry;
using OpenTelemetry.Context.Propagation;   // TraceContextPropagator, PropagationContext
using OpenTelemetry.Trace;
```